Anthropic's education team has shifted away from emphasizing specific behaviors for AI fluency and toward broader, more durable mindsets. Two examples are "today's AI is the worst AI you'll ever use" and "verify in proportion to the stakes." Anthropic's reasoning is that AI changes so fast that mastering features alone won't lead to lasting fluency. In its August 2026 post on Claude Academy, it noted that once-useful behaviors like "describe your audience" had become less important with the newest models, because Claude would ask for that information if it was needed for a high-quality output.